**Do transcripts clean themselves up once a self-hosted session is over?**

*I assumed Claude Managed Agents sessions with memory stores leave nothing behind when the sandbox is mine.*

They don't clean themselves up. Sessions are stateful resources, and a transcript persists until you delete it. Consistent with that, memory stores in self-hosted sandboxes are not eligible for zero data retention (ZDR). The one exception is self-hosted Managed Agents under Legacy ZDR. If you want a session's transcript gone, the deletion is yours to perform. Note the release status as well: the feature is in beta on the Claude API, under the beta header `managed-agents-2026-04-01`.